A developer of a trivia game host notices that every request repeats the whole exchange so far. Players answer within seconds, and she would like to send only what is new.

Message threads, a beta feature of the Claude API, fit this case. By default the Messages API is stateless and needs the full history every time. With a thread, the API can keep the conversation, and each later request carries just the new messages.

A thread is best-effort and short-lived, with two time limits to design around. She should plan for it to expire 5 minutes after the last response that the API stored. Separately, the API deletes every thread no more than 1 hour after its last use. Rapid rounds of trivia suit those limits, but a player who returns the next day won't find the thread there, so her app keeps its own copy of the conversation.